**Q: My tool result is built, and I want to tack on an extra instruction for Claude. In C#, what do I hand back to the runner, and in which order?**

Pass three messages to `runner.PushMessages(...)`: the assistant turn, a user message carrying the tool result, and then your follow-up. In the Claude API's C# SDK tool runner (beta), this call takes over message history, so the runner skips its own append for that turn. Do it only when the stop reason is `tool_use`. Below, `message` is the response from the loop and `toolResult` is your `BetaToolResultBlockParam`. The assistant content is rebuilt by serializing each block's `Json`:

```csharp
runner.PushMessages(
    new BetaAssistantMessageParam
    {
        Content = new BetaMessageContentParam(
            JsonSerializer.SerializeToElement(
                message.Content.Select(block => block.Json).ToArray()
            )
        ),
    },
    new BetaUserMessageParam { Content = new List<BetaContentBlockParam> { toolResult } },
    new BetaUserMessageParam { Content = "Please be concise in your response." }
);
```